**Secret manager access in a self-hosted Agent Proxy setup**

The self-hosted Agent Proxy (public beta) for Claude Code runners comes with a limit on secret managers. Identities that sessions can use must not be able to read the secrets used by the proxy, the runners, or the orchestrator. Two reads are permitted as exceptions: the proxy may read its own secrets, and each runner may read the secret it starts with.